Delegation is the opening half of the Delegation-Diligence loop, the outer loop that frames each AI interaction in Claude Academy's AI Fluency for Small Businesses course. It happens upfront and covers three choices: the right task to give AI, the right tool to use, and the right data to bring. Delegation also includes deciding what should stay with you instead of being handed off.